An engineer drawing the architecture diagram for an online game's chat-summary service has one box left unlabeled. She knows the players' text goes to Claude, but she doesn't know whose infrastructure handles it or where anything kept afterward is stored.

Her service uses Claude in Microsoft Foundry with the "Hosted on Azure" option, so the answer is Azure for both. On deployments hosted on Azure, Anthropic processes the prompts (what the service sends) and the completions (what Claude returns) on Azure infrastructure. Retained content is stored there as well. That retained content includes anything that Anthropic's safety systems flag for Anthropic to review.

One arrow on the diagram does leave Azure: operational data that holds no prompts or completions is kept on Anthropic's systems. These statements describe deployments hosted on Azure specifically.